**Our Claude Fable 5.1 release agent must check with a human before tagging a version. Do I soften the start of the autonomy prompt to allow that?**

No. The autonomy block, system prompt text that keeps Claude Fable 5.1 from ending its turn early, begins like this:

```text
You are operating autonomously. The user is not watching in real time and cannot answer questions mid-task, so asking 'Want me to…?' or 'Shall I…?' will block the work.
```

Telling the model that the user isn't watching carries much of the block's effect, so keep that wording as written. The way to get mandatory stops is to add a sentence after it that lists the specific confirmations your product needs. For your agent, that added sentence would say to stop and confirm before tagging a release.